**Q: I built an animated background mod for the Code tab in the Claude Desktop app, but all I get is the static picture. Where do I start looking?**

Check reduced motion before anything else. In a Claude Code mod, an animated backdrop is a `Shader` element, which runs GPU code for each pixel, wrapped around a still `Svg`. When the shader can't run, you see the `Svg` alone, and reduced motion keeps any shader from running.

If you don't need reduced motion, change two settings: turn it off in your system settings, and set **Motion** to **System** in the Desktop app's **Settings > General**. `Shader` also requires Claude Code v2.1.326 or later in the Code tab.